Two objects sit in a master's student's notebook, one with gene counts and one with surface protein counts for the same cells. He is unsure how to hand both to a model that takes one data object.

totalVI, the scvi-tools model for CITE-seq data (RNA plus surface proteins), expects the protein data in the `obsm` slot of a single AnnData object. The totalVI reference in the scvi-tools skill of Anthropic's Bio-Research plugin copies the RNA object, places the protein matrix in `adata.obsm["protein_expression"]`, calling `.toarray()` first if the matrix has that method, and keeps the protein names in `adata.uns["protein_names"]`:

```python
adata = adata_rna.copy()

adata.obsm["protein_expression"] = adata_protein.X.toarray() if hasattr(adata_protein.X, 'toarray') else adata_protein.X

adata.uns["protein_names"] = list(adata_protein.var_names)
```

The stored names are used later to label proteins during quality control and plotting.